**I'm new to plugins and I've got a messy spreadsheet of contacts plus a pile of newsletter sign-ups. Is that the sort of job the skill in MailProbe is meant for, or does it only handle one address at a time?**

Lists are in scope. MailProbe, an email verification plugin in the Claude marketplace, includes a skill named `mailprobe`, and the skill's description says when to use it. One case is a user asking whether an email address exists or can receive mail. The other is a user who wants a collection of addresses cleaned, and the description names three kinds: a mailing list, a file of contacts, and sign-up addresses. A request to clean your contacts file or your sign-ups matches that description, as does a question about a single address.